A developer at a school district knows the channel he wants Claude in as "the library staff channel" and wonders how to name it in an API request. The beta Set Up Slack Channel endpoint for Claude Tag in the Claude API (`POST /v1/organizations/claude_tag/slack_channels`) identifies the channel by Slack's own identifiers, inside a `slack` object. `channel_id` is the channel's Slack identifier and begins with `C` or `G`. `workspace_id` is the identifier of the workspace containing the channel and begins with `T`. Both are strings of 2 to 32 characters.

```json
{
  "slack": {
    "channel_id": "C0456EFGH",
    "workspace_id": "T0123ABCD"
  }
}
```

One condition applies: the workspace must be owned by the organization, so a partner library's workspace that the district does not own cannot be used.